After a morning deployment, you might want to see whether Claude token consumption jumped. Daily buckets can't show it, as they end at the most recent UTC midnight. Hourly or per-minute buckets can, with two caveats: the data trails by roughly 30 minutes, and no bucket is reported until it closes. The endpoint for this same-day check is the Admin API's legacy usage report, called with `bucket_width` set to `1m` or `1h`:

```
GET /v1/organizations/usage_report/messages?bucket_width=1m
```